**Legitimate skepticism, according to Anthropic's retail guide**

Anthropic's Enterprise AI Transformation Guide for Retail treats retail professionals' skepticism about AI as legitimate, because earlier technology initiatives promised easier work and instead added burden and lost customer trust. It lists five such disappointments: e-commerce platform migrations that disrupted sales during peak season, "omnichannel" systems that created more integration problems than solutions, personalization engines that recommended irrelevant products, inventory systems that showed phantom availability, and marketing automation that generated off-brand content.